A reviewer on a weather-alert service rejects a pull request that grants broad STS access to an EC2 instance's role and asks which action the instance really needs to sign in to Claude with its AWS identity.

For Workload Identity Federation to the Claude API through AWS STS, the action is `sts:GetWebIdentityToken`. It lets the workload request an AWS-signed OIDC token asserting its IAM identity. Attach this policy to the IAM role that the Lambda function, EC2 instance, or ECS task runs as:

```json
{
  "Version": "2012-10-17",
  "Statement": [
    {
      "Effect": "Allow",
      "Action": ["sts:GetWebIdentityToken"],
      "Resource": "*"
    }
  ]
}
```

The policy alone is not sufficient. The AWS account must also have **Outbound web identity federation** enabled, and that flag is off by default.